Analytics Chat, the Claude Enterprise feature for asking Claude about organizational usage, accepts questions on adoption, spend, seats, connectors, or skills. Anthropic names these five subjects in its changelog announcement. The same entry shows one example of the feature at work: Analytics Chat, picked in the Analytics sidebar, answers which groups are most active.